**Q: My understanding is that when @Claude has custom instructions at several levels, the org text comes first in the prompt and the identity profile text comes last. Can you confirm?**

That is correct. Custom instructions are free text appended to Claude's system prompt, and at runtime @Claude concatenates them in this order:

```
org-level agent  →  workspace agent scope  →  channel agent scope  →  each bound profile's addendum
```

The org-level agent's text leads, the workspace agent scope's text follows, and the channel agent scope's text comes third. After those, the instructions addendum from each bound identity profile is added. The `config-guide` skill of Anthropic's claude-tag-troubleshoot plugin documents this sequence.